A sales team's command-line helper should take one sentence, let Claude consult and update the calendar as often as needed, and print only the closing answer.

The beta tool runner in the Anthropic Python SDK covers this in one expression. Its `tools` argument takes the `@beta_tool`-decorated functions themselves. Chaining `.until_done()` drives the loop to its end and hands back the last message, whose text blocks hold the answer.

```python
import json
import anthropic
from anthropic import beta_tool

client = anthropic.Anthropic()

@beta_tool
def create_calendar_event(title: str, start: str, end: str) -> str:
    """Create a calendar event."""
    return json.dumps({"event_id": "evt_123", "status": "created", "title": title})

@beta_tool
def list_calendar_events(date: str) -> str:
    """List all calendar events on a given date."""
    return json.dumps({"events": []})

final_message = client.beta.messages.tool_runner(
    model="claude-opus-5-6",
    max_tokens=1024,
    tools=[create_calendar_event, list_calendar_events],
    messages=[{"role": "user", "content": "Book a demo on March 30, 2026 if I am free."}],
).until_done()

for block in final_message.content:
    if block.type == "text":
        print(block.text)
```

Filter `final_message.content` on `block.type == "text"` before printing.